**Why a Claude Tag network request gets stopped**

A request leaving a Claude Tag sandbox can be stopped for two reasons in an Anthropic-hosted environment. It may use something other than HTTP or HTTPS, the only protocols that get through. Or nothing may permit it: a request has to match a connection rule, a domain entry (a host allowed without a credential) or an environment setting, and one that fits none of the three is blocked. Both limits apply at Agent Proxy, the network boundary for Claude Tag, the Slack product on Team and Enterprise plans.